**Decision guide: review and setup features in the Claude Code 2.1.304 changelog**

The Claude Code 2.1.304 changelog added four features for reviewing code, checking an agent or preparing auto mode. Each answers a different need.

**If you want every repository in a GitHub organization reviewed,** use the new option in Code Review admin settings. It spares you selecting repositories one at a time, and it covers those added later.

**If you need to set the level of Code Review,** the choice belongs to Owners. They pick Quick, Standard or Deep for the organization, and Standard applies by default.

**If one repository needs different treatment,** an Owner can give it its own level. For example, the organization can stay on Standard while a single repository is set to Deep.

**If you run a Managed Agents agent and want its settings checked,** run:

```
/claude-api managed-agents-secure
```

It sets the agent's configuration against Anthropic's published security guide. The command only compares, and it changes nothing.

**If auto mode should know more about your environment,** run:

```
/auto-mode-setup
```

This guided setup teaches auto mode by reading your project and your recent sessions. Users on Bedrock, Vertex, Foundry or the Claude apps gateway can run it, and so can sessions with telemetry disabled.

The Code Review features work at the level of an organization and its repositories, while the two slash commands are typed in Claude Code.